**Reviewing a pull request that prepares our staging and production values for the self-hosted Claude Managed Agents move to Agent Sandbox `v1beta1` on GKE. What should I look for in the diff?**

Check two things in each environment's sandbox values file, `cma-values.yaml`, which configures the sandbox Helm chart.

First, `gke.sandboxAPIVersion` should be gone. The key is removed rather than changed to a new value, and a file that never set it needs no edit there. Second, any `image.tag` or `image.references` must match the release that your server runs.

Both checks apply to every environment's file, so confirm that the diff covers staging and production. Make these edits before the `helm upgrade` that switches an environment to `v1beta1`.